**No need to split the request**

Suppose you ask Claude to find a company's logo on a web page, sending a page screenshot to click on and a large copy of the logo for reference. Resizing the screenshot would misplace the click, while resizing the logo does no harm. Both can travel in one Messages API request, because every image block is judged by its own setting alone. Leave the logo's block unmarked so it is downsized if needed, and give the screenshot's block `"transformations": {"oversized_image": "error"}`.